Time lost in queues or awaiting approval, failed steps that must be done again, handoffs, steps that add no value, and tasks that could be automated make up a list of five types of process waste. Their labels, in order, are Waiting, Rework, Handoffs, Over-processing and Manual work. The list comes from step 2, "Identify Waste", of the `process-optimization` skill in Anthropic's Operations plugin.